**Why a Go tool runner doesn't compact at the moment you ask**

A compaction in the Anthropic Go SDK's tool runner waits for the turn in progress. Tool calls belonging to that turn are run, and if the turn stopped with `pause_turn`, it gets resumed and finished. Only then does the summary request go out, after which the API's compaction response becomes the runner's message history and the loop continues. Asking twice before that point leaves one pending compaction, the later one. This deferred behavior belongs to `runner.CompactBeforeNextTurn()`, which requires the `compact-2026-09-04` beta in `Betas`.